**Q: Our Zoom Scribe calls are succeeding and we're close to launch. I suspect we still need to agree on what shape of transcript the rest of our code consumes. Is that a real pre-ship step or am I overthinking it?**

It is a real step. The Scribe runbook in the partner-built Zoom plugin for Claude calls it confirming the post-processing contract, and it involves two decisions. The first is whether downstream code expects `text_display`, segments or word-level timings. The second is whether channel separation or diarization (distinguishing which speaker said what) is required, which the runbook says to decide before shipping.